# Worked example: two requests reach one Claude Code `spawn-runner` hook

A platform team runs on-demand runners for a Claude Code self-hosted environment (public beta, Team and Enterprise plans) with `--min-idle` set. The orchestrator calls their `spawn-runner` hook for each spawn request, and the hook begins like this:

```bash
set -u
if [ -z "$CLAUDE_RUNNER_SESSION_ID" ]; then kind=prewarm; else kind=session; fi
echo "$kind reason=${CLAUDE_RUNNER_SPAWN_REASON:-} size=${CLAUDE_RUNNER_META_SIZE:-}"
```

**Request one is pre-warming.** It boots a standby runner ahead of any particular session. The session ID and `CLAUDE_RUNNER_SESSION_UUID` are empty, and `CLAUDE_RUNNER_CLIENT_PLATFORM` is unset. The resulting runner registers unbound and picks up queued work like a fixed-fleet runner. The hook doesn't test `CLAUDE_RUNNER_ATTEMPT` for `0`, because that per-session logging counter is neither a retry nor a request count and a session request can also carry `0`.

The `:-` defaults keep the script alive under `set -u`. Labels from `--hook-label`, the client platform (`ios` or `desktop_app`, for example) and the spawn reason can all be unset. The reason, such as `resumed` or `runner_lost`, requires Claude Code v2.1.318 or later on the orchestrator.

**Request two is for a session.** The hook verifies the `exp` claim of the work-order JWT, the token the runner registers with. It compares against `CLAUDE_RUNNER_ORDER_SERVER_TIME`, taken from the poll response's HTTP `Date` header, since the local clock may be skewed. That variable is empty if the gateway omitted the header.

The platform is briefly unreachable, so the hook exits 1. The session backs off and is re-offered, as it would be had the hook outlasted `--hook-timeout`. The next submission succeeds with exit 0. Ten straight failures, or one exit of 2 or higher, would have blocked the session until a new user message or an Owner's **Retry** in the **Activity** tab.